In a news-monitoring tool, a lead agent sends a helper off to scan many feeds. The developer sees that the helper has read some findings, but the lead agent hears nothing for a long time. One extra model request also appears.

Both observations fit subagents with async tools in Claude Managed Agents (beta, header `managed-agents-2026-04-01`). A subagent is an agent on its own thread within the session. Its final reply to the primary thread waits until the subagent's turn ends. It can send a message sooner, which is the route for early findings such as a breaking story.

The extra request likely comes from a reminder. A subagent can read a script's output and then wait without replying to the primary thread. The server can remind it once to reply, and that reminder adds a model request.